**Is there a quick explainer on what an AI knows about me once I've typed in personal details?**

Yes. Claude Academy has a video tutorial called "What does AI know about me?", and it runs 5 minutes. The question it takes up is the one you're asking: when a person gives an AI details, what does the AI actually know? To answer that, the video follows the information you share through the four places where it can end up. You can find it at https://academy.claude.com/tutorials/what-does-ai-know-about-me.